A project lead's literature review pilot is entering its third month, and she needs leadership to fund what comes next. Her slide currently shows one strong headline number.

Anthropic's Enterprise AI Transformation Guide for Life Sciences asks for more in Days 61–90, the "Scale" phase of its 90-day pilot roadmap. This final month converts pilot results into an expansion mandate.

She first runs a post-mortem that looks past the headline numbers to the workarounds, surprises and adoption patterns that the pilot revealed. Next she takes the results to the steering committee, the group convened in the first month with an executive sponsor. There she presents metrics against the baselines set in month one and secures budget and sponsorship for the next wave.